Priya maintains a Rails support tool whose dependencies were frozen in March 2026 at version 1.25.0 of the Anthropic Ruby SDK (anthropic-sdk-ruby). Her team wants to start using Anthropic's agent product, and a colleague has proposed hand-writing HTTP calls because nothing in the installed library seems to cover it.

The product is Claude Managed Agents, and an upgrade replaces the hand-written calls. The Ruby SDK added support for Claude Managed Agents in version 1.31.0, released on 2026-04-08, so 1.25.0 predates it.

Version 1.31.0 is the starting point, and related capabilities came later. Version 1.36.0 (2026-04-23) added the Managed Agents Memory public beta, and version 1.39.0 (2026-05-06) added multiagents, outcomes, webhooks and vault validation. If Priya needs those, she should upgrade to at least those releases.